**`custom_tool_use_id`, `tool_use_id` and `mcp_tool_use_id` in Managed Agents events**

These three fields tie a result event to the tool call it closes in a Claude Managed Agents event stream (beta namespace). `custom_tool_use_id` on `user.custom_tool_result` points to an `agent.custom_tool_use` call. `tool_use_id` on `agent.tool_result` points to an `agent.tool_use` call. `mcp_tool_use_id` on `agent.mcp_tool_result` points to an `agent.mcp_tool_use` call. The Python reference loop (Python 3.11+, `anthropic` 2.19.0+) marks the matching entry in its `states` dictionary.

```python
case "user.custom_tool_result":
    states[event.custom_tool_use_id] = "closed"
case "agent.tool_result":
    states[event.tool_use_id] = "closed"
case "agent.mcp_tool_result":
    states[event.mcp_tool_use_id] = "closed"
```